**Setting up trace export from a Google Cloud project**

Arjun administers his company's Claude access on Google Cloud (Anthropic managed) and signs in with `gcloud`. He wants traces from all of the organization's workspaces sent to the company's OpenTelemetry collector and needs the right URL and credential.

He creates a telemetry destination, the beta object that registers a collector's OTLP/HTTP endpoint. On Google Cloud (Anthropic managed), the POST goes to `claude.googleapis.com` under his project, in the `global` location:

```bash
curl https://claude.googleapis.com/v1/projects/$ANTHROPIC_GOOGLE_CLOUD_PROJECT/locations/global/claudeOrganization/invoke/v1/organizations/telemetry_destinations \
    -H 'Content-Type: application/json' \
    -H 'anthropic-version: 2026-10-21' \
    -H "Authorization: Bearer $(gcloud auth application-default print-access-token)" \
    -d '{
          "endpoint_url": "https://gateway.example.com",
          "workspaces": {
            "type": "all"
          }
        }'
```

The bearer token comes from `gcloud auth application-default print-access-token`, and the `anthropic-version` header is `2026-10-21`. Arjun sets `$ANTHROPIC_GOOGLE_CLOUD_PROJECT` to his project and replaces the example URL with his collector's `https` base URL.